Halfway through typing a long, careful request about a tricky data migration, an analyst realized he wanted a different model to handle it. His habit was to copy the draft somewhere safe, change the model, and paste it back. Claude Code 2.0.65, released December 11, 2025, added the ability to switch models while writing a prompt. The shortcut depends on the operating system: alt+p on Linux and Windows, and option+p on macOS. The analyst used a Windows laptop at work and a Mac at home, so he pressed alt+p on the first and option+p on the second. Either way, he could change the model in Claude Code in the middle of composing the migration request, with no need to set the draft aside.